**Two ways work reaches Claude at Brainlabs: a comparison**

Brainlabs, a media agency with offices across the US, UK, LATAM and APAC, rolled out Claude Cowork to about 1,000 employees over four weeks. Anthropic's case study of the agency describes work reaching Claude in two ways, depending on whether a person or an event starts it.

*Started by a person.* Employees hand recurring tasks to Cowork inside the tools they already use and pick up finished work afterward. CTO Ben Vincent applies it to his own thinking, using Cowork as an ideation tool for the "bunch of random ideas" he never has time to explore. In his words: "Now I can write the idea down in Cowork, and Claude will go investigate, build me a document, and I have all the information I need." The trigger here is Vincent writing the idea down.

*Started by a change of state.* Brainlabs is one of the early customers running Managed Agents inside Notion, a setup that triggers Claude when work changes state. Vincent described it this way: "We get them to look at the Notion boards, and when something is happening it fires off to Claude." One example is Get Stuff Done, a task agent that works tickets on a Kanban-style board. A Notion agent tags a task with "Claude" when it judges the work complex enough, and the managed agent takes it from there, drawing on the company's skills library and connectors to Slack, Google Calendar and other platforms to produce outputs such as PowerPoints and research documents.

The case study reports that, with these agents firing inside Notion, Brainlabs was seeing what proactive, not just reactive, automation looks like inside a working agency.